**Model fact or eval bug?**

A Claude agent scores zero on a case that looked easy. The model may have erred, or the eval may be faulty, and the number alone cannot say which. Settling it without running the case again takes the messages, tool calls, tool results and errors from that trial, plus what the grader received and returned. No other habit does more for debugging an eval than keeping that record for each case and rep (repeated trial). The record is the full trajectory.